**Decision guide: let Claude choose a tool, or force one?**

The `tool_choice` parameter of the Claude API controls how Claude selects among the tools in a request. The first question is whether the tool should run sometimes or always. The results below come from the Claude Cookbook "Tool choice" notebook (published May 15, 2024), which uses `claude-haiku-5-5`.

**The tool is needed only sometimes.** Use `{"type": "auto"}` and invest in the prompt. Claude can often be over-eager to call tools under `auto`, and detailed instructions help it tell the two cases apart. With such a system prompt, `claude-haiku-5-5` called `web_search` for "Who won the most recent Super Bowl?" yet answered "Who won the superbowl in 2022?" unaided.

**One tool should run every time.** Scoring the sentiment of every tweet is an example. The notebook's `print_sentiment_scores` tool requires three `"number"` properties (`positive_score`, `negative_score` and `neutral_score`, each described as ranging from 0.0 to 1.0), and Claude supplies those values by calling it. A skipped call therefore yields no scores. That happened under `auto` without a well-written prompt: "Holy cow, I just made the most incredible meal!" drew a conversational reply from `claude-haiku-5-5`. Forcing the tool suits this task:

```python
tool_choice={"type": "tool", "name": "print_sentiment_scores"}
```

**Check the model before forcing.**

| Model | Forced `tool_choice` (`"tool"` or `"any"`) |
|---|---|
| Claude Haiku 5.5 | Accepted |
| Claude Opus 5.5 | Rejected with a 400 |
| Claude Sonnet 5.5 | Rejected with a 400 |
| Claude Fable 5.1 | Rejected with a 400 |

On a model that rejects it, the options are `auto` with an explicit instruction naming the tool, `"strict": true` in the tool definition, or structured outputs through `output_config.format`.